Trustfull is a fraud intelligence platform. It helps organizations detect fraud and investigate it, drawing on signals from three kinds of identifier: phone numbers, email addresses and IP addresses. Trustfull is listed on the Claude marketplace, where its connector brings this fraud intelligence and Trustfull's risk assessments into Claude.